**Q: With Claude Managed Agents in Python, do I send my prompt and then start listening for events, or the other way round?**

Listen first. Open the session's event stream, send the `user.message` event inside the `with` block, and then loop over the stream, choosing what to do from each event's `event.type`:

```python
with client.beta.sessions.events.stream(session_id) as stream:
    client.beta.sessions.events.send(
        session_id,
        events=[{"type": "user.message", "content": [{"type": "text", "text": "Deploy main to staging."}]}],
    )
    for event in stream:
        match event.type:
            case "agent.message":
                for block in event.content:
                    if block.type == "text":
                        print(block.text)
            case "session.status_terminated":
                break
```

A complete client adds cases for `agent.custom_tool_use` (the agent calls your tool) and `session.status_idle` (check its stop reason to see whether the turn is over). Managed Agents is in beta.